Eligibility criteria that Anthropic approved in writing are the first test a platform applies when deciding whether an end customer can get Enterprise Frontier Safeguards (EFS). The platform records three things: the criteria, the date, and the result. A customer who meets the criteria and also has a direct agreement with the platform can be marked as eligible with no lookup in Anthropic's eligibility list. When the customer falls short of the criteria, the platform also checks that list.